**Q: Ruby `mcp` gem: how do I connect a client to a local server script?**

Use the stdio transport. Connecting to a Model Context Protocol (MCP) server this way takes three steps: build the transport, wrap it in a client, and call `connect`.

```ruby
transport = MCP::Client::Stdio.new(command: command, args: [server_script_path])
client = MCP::Client.new(transport: transport)
client.connect
```

Here `command` is the program that launches the server, such as `"ruby"`, `"python3"` or `"node"`, and `args` is an array holding the path to the server script. `MCP::Client::Stdio.new` describes how to reach the server, `MCP::Client.new` receives it through the `transport:` keyword, and `connect` is its own call on the client afterwards.